Routers, server-side fallbacks and a fallback after a refusal can all change the Claude model without your code requesting it, and a turn can even come from another provider's model. For preserved thinking, the feature that decides which earlier thinking blocks a supported Claude model can use, the response is the same each time: continue to send the full conversation. One case differs. A turn containing a `fallback` block has a rule of its own about which blocks to omit when it is sent back.